**Section 4.2, Scientific Rationale for Study Design**

Section 4.2, Scientific Rationale for Study Design, of the NIH/FDA clinical protocol template in Anthropic's anthropics/healthcare clinical-trial-protocol skill asks for the rationale behind the type and selection of control, for example placebo, active drug, dose-response or historical. It asks as well for the rationale behind the study design, such as non-inferiority as opposed to superiority. Authors should also discuss known or potential problems with the chosen control group in light of the specific disease and intervention(s) being studied.